Liam set a preference in the Claude Code settings file in his home directory. It works in most projects but is ignored in the repository his team shares, and he can't see why.

Claude Code reads configuration from a hierarchy of sources. From highest priority to lowest:

1. Managed settings, either server-managed or endpoint-managed, which apply enterprise-wide
2. Command-line arguments, for the session
3. `.claude/settings.local.json`, personal settings for the project
4. `.claude/settings.json`, shared project settings kept in Git
5. `~/.claude/settings.json`, global user settings

Liam's file is at the bottom, so the team's `.claude/settings.json` outranks it. Putting his preference in `.claude/settings.local.json` places it above the shared file for that project. That won't help if the value comes from his organization's managed settings, which cannot be overridden by user or project settings.